Adaptive thinking is a Claude API mode in which Claude itself determines when to think and how much. It is supported by Claude 4.6 and later models and by Claude Mythos Preview, and is requested like this:

```text
thinking: {type: "adaptive"}
```

Thinking is especially helpful for complex multistep reasoning and for reflecting after tool use. Agentic work is the recommended fit for adaptive thinking, including multistep tool use, complex coding, and long-horizon agent loops.